The `next` branch of anthropics/anthropic-sdk-csharp, the official C# SDK for the Claude API, belongs to release automation. The repository's CLAUDE.md tells contributors not to open pull requests against it or push to it, since a commit that lands there outside the release flow breaks the sync. Pull requests target the default branch instead, which is `main` on the public repo. Before asking for review, a contributor should rebase onto the current default branch, because a stale base shows up as dozens of unrelated "changed" files.